An IT administrator at a shipping firm registered a bucket with Anthropic, never attached it to anything, and now wants it gone. He expected an immediate deletion but got a refusal.

The bucket is an External Storage resource in the Claude API (beta), meaning a bucket registered from the organization's own cloud account. His request was:

```
DELETE /v1/organizations/external_storage/{external_storage_id}
```

The response was HTTP 400 with `error_code` set to `external_storage_in_workspace_policy`. That code means an Enterprise Frontier Safeguards workspace policy lists the storage as allowed storage, and External Storage can't be deleted while such a policy lists it.

Storage that is pending configuration, available, or active but never attached is normally deleted at once. A listing in an Enterprise Frontier Safeguards workspace policy is the exception to that rule, so the delete stays blocked for as long as the listing remains.